**When blank output earns points**

Empty output or one constant answer should get close to 0% from the eval of a Claude-powered app. A noticeably higher score points to a problem in the runner or grader. That deliberately worthless submission is called the null. Its counterpart should land near 100%: the reference answers, or an input that has to pass, known as the oracle. Both travel through the complete runner-plus-grader path.